**ngrok is out for Inference hooks, I hear. Would a competing tunnel product get me past that?**

Swapping vendors won't help. The restriction applies to reverse-tunnel hosts as a category, ngrok and similar tunnel services alike. They aren't supported because Anthropic's network policy blocks them.

Your AI security server, the HTTPS service that Anthropic calls for allow or deny verdicts in a Claude Enterprise organization, should be hosted on a domain you control. That holds for a first test as much as for a full deployment. A workable setup is a TLS-terminating reverse proxy on your own publicly routable host, serving an `https://` URL on port 443 and forwarding requests to the server process.